An invoice extractor on Claude Opus 4.5, or an older Opus model, may get JSON by prefilling the assistant turn or by setting `output_format`. On Claude Fable 5.2, the prefill becomes an instruction in the system prompt. For the format parameter, organizations with customer-managed encryption keys send none at all and validate the returned JSON themselves. Everyone else renames it in the Messages API request:

```text
output_format  ->  output_config.format
```

Go and C# write the new name as `OutputConfig.Format`, PHP and Java as `outputConfig.format`, and Ruby as `output_config.format_`, with a trailing underscore.